# The beta Messages API on the Claude platform: two endpoints and some supporting types

The beta Messages API reference of the Claude platform describes an endpoint for generating a reply and an endpoint for measuring a message. Both use the HTTP method POST.

The first is called Create a Message, and its path is `/v1/messages`. A caller sends a structured list of input messages, which can hold text, images or both. The model then generates the next message in the conversation.

The second endpoint extends that path to `/v1/messages/count_tokens`. Its job is to count the number of tokens in a Message.

```
POST /v1/messages
POST /v1/messages/count_tokens
```

Besides the endpoints, the beta API defines many named types, and the ones covered here start with the prefix `Beta`. Two of them concern billing. `BetaBillTo` states who is billed for a request, and it has exactly two possible values, `"self"` and `"user_profile"`. `BetaBillingPolicy` is an object that declares which organization is billed for the request.

Another pair of types describes output from bash code execution. `BetaBashCodeExecutionOutputBlock` and its parameter counterpart, `BetaBashCodeExecutionOutputBlockParam`, have the same two fields. One is `type`, which is always `"bash_code_execution_output"`, and the other is `file_id`, a string. In `BetaBashCodeExecutionOutputBlock`, the `type` field defaults to `bash_code_execution_output`. With a placeholder standing in for the file identifier, either type looks like this:

```json
{
  "type": "bash_code_execution_output",
  "file_id": "<file id>"
}
```